When a Claude Enterprise member on a custom role sees only "Needs approval" and "Blocked" in their personal approval menu for a connector tool, their access is capped at "Always ask," which strips out the "Always allow" choice and the "Always ask" choice where it is available. A grayed-out tool means the cap is "Blocked." This cap, which results from the member's role grants and the organization-wide tool policy, is called the effective ceiling.